A nephrologist writing her first multicenter drug protocol wants to know where to put the description of the pill, its dosing schedule and the pharmacy logistics. The clinical-trial-protocol skill in the healthcare plugin of Anthropic's GitHub repository anthropics/healthcare ships an asset that answers this: `FDA-Clinical-Protocol-Template.md`. It is a suggested format for Phase 2 and 3 trials funded by the National Institutes of Health (NIH) and run under an FDA Investigational New Drug (IND) or Investigational Device Exemption (IDE) application. Her three topics fall under Section 6, Study Intervention. What the product is goes in 6.1.1, Study Intervention Description. How much is given and when goes in 6.1.2, Dosing and Administration. How supplies reach the site and are disposed of or returned goes in 6.2.1, Acquisition and accountability. The skill's README states that its protocols are preliminary and do not constitute FDA or IRB approval.